**How to review the citations in a use-case-triage output**

This procedure is for an attorney checking a draft produced with the `use-case-triage` skill, from the ai-governance-legal plugin in Anthropic's claude-for-legal repository.

1. **Look for missing tags.** The skill requires Claude to tag any regulation, statute, rule, directive, standard or guidance on which the classification depends. Read the triage reasoning, the red-line explanation and the conditions list for bare citations. An untagged "Art. 22(1)" is, by the skill's account, the spot where a fabricated pinpoint gets past a reader.

2. **Identify where each citation came from.** Citations that did not come from model knowledge carry their own tags:
   - `[registry]`: the use case registry in the company's practice profile
   - `[Westlaw]`, `[EUR-Lex]`, `[regulator site]` or the MCP tool name: a connected legal research tool
   - `[web search — verify]`: a web search
   - `[user provided]`: supplied by the user

3. **Sort the model-knowledge citations.** These fall into three tiers, `[settled]`, `[verify]` and `[verify-pinpoint]`, which rank how much checking each one needs.

4. **Keep `[settled]` items on the list.** That tag marks stable, well-known statutory and regulatory references unlikely to have changed, such as GDPR Art. 22 as a concept or the existence of Regulation (EU) 2024/1689 as the EU AI Act. The skill gives them lower priority but still expects verification before certifying.

5. **Expect the tags to be intact and distinct.** Claude is instructed never to strip the tags or collapse them into one. The skill keeps the tiers separate so that the real verification work stands out, on the view that "a reader who verifies everything verifies nothing."